"Do I have to set this up once for the web, again for the phone app, and again for desktop?" asks Hannah, an IT administrator about to let her engineers send Claude Code work to company servers. She also wants to know how each engineer chooses where a task runs.

With a Claude Code self-hosted environment, a named destination backed by machines in her network, one setup is enough. The environment then appears in the environment picker on every supported surface.

The picker is part of the session-start UI. When a developer starts a cloud session, one that runs somewhere other than their own machine, it lists Anthropic-hosted environments alongside any the organization has created, and the developer selects one. Choosing Hannah's environment sends the session to her hosts. The feature is in public beta on Team and Enterprise plans and is off by default.